**Does `save_to_disk` work for Claude in Chrome screenshots?**

*Last time I tried it, `save_to_disk` on a screenshot produced no file at all. I've been telling my team that it's a dead option.*

That was accurate for older versions, where `save_to_disk` on Claude in Chrome screenshot actions did nothing. Claude Code 2.1.211 (July 15, 2026) changed it: with that release, the option wrote the screenshot image to disk and returned the path of the file. Your team can use it on 2.1.211 or later, and `claude --version` shows which version is installed. The same release made one other Claude in Chrome change, hardening the validation of paths used for file uploads.